The Helm connection check for a Claude Enterprise MCP tunnel consists of two `kubectl` commands:

```bash
kubectl -n mcp-tunnel get pods -l app.kubernetes.io/component=gateway
kubectl -n mcp-tunnel logs -l app.kubernetes.io/component=gateway -c tunnel-client --prefix --tail=-1 |
  grep -E "relay authenticated|at capacity"
```

The first should report `2/2` under `READY` for each pod. The second searches the tunnel client's log: its `relay authenticated` lines should list your route names, with no `at capacity` line. Replace `mcp-tunnel` if your install has another name. Research preview tunnels need release 3.0.0 or later.